**One total for a group of projects, viewed in claude.ai**

Two claude.ai projects that both have `cost_code` set to `CC-4410` add up to a single total when Claude Enterprise usage and cost are grouped by the `cost_code` tag key. When reading such a total, note that tags on chats and sessions are counted in it as well. The view is under **Organization settings** and is called the spend by project or tag page (`https://claude.ai/admin-settings/usage/projects`); choose your tag key as the grouping there.